The `list` subcommand under `ant profile` shows the profiles of `ant`, the Claude Platform command-line tool, and it needs no arguments:

```bash
ant profile list
```

A profile is the record under which the CLI stores a sign-in, along with the organization and workspace chosen for it. Profile names are what other commands take through `--profile`, as in `ant profile get --profile other-ws`.